Getting Claude's reply back does not tell you that the server saved the turn. The Claude Messages API leaves that information out of its responses to create and continue requests, and you learn the outcome one step later, when the following continue request either works or returns `thread_not_found`. For that reason an application needs its own copy of all messages and code that can resend the full conversation, in place from day one. With message threads (beta), your application stays the source of truth.